When a design calls for images inside Claude Managed Agents sessions, the platform choice deserves an early look, because three platforms show vision (Claude's image input) for the Messages API and list no Managed Agents entry beside it. On these, the listed way to send Claude an image is a Messages API request, with any Claude model. The three are Microsoft Foundry, Amazon Bedrock (bedrock-runtime), and Claude Models on Google Cloud (Google managed).